A logistics startup runs a Model Context Protocol (MCP) server for booking freight. Its engineers keep a separate folder of step-by-step guidance that teaches an agent how to use the booking tools, and they email that folder to every new customer.

The MCP Skills Extension (SEP-2640, created 2026-04-23) fits this case. It sets out a convention for delivering Agent Skills through MCP itself, built on the Resources primitive that the protocol already has. A skill, in this sense, is a directory of files that gives an agent structured workflow instructions, and the smallest possible skill holds just a `SKILL.md`. The team can shape its guidance folder into such a directory and serve its files as resources from the freight server. SEP-2640 records the accepted design, while the current MCP specification holds the authoritative requirements.